**Seeing the cost and usage of each skill**

After subagents have been folded into one agent loop, their work lives in skills that the main agent loads on demand. A team may want to see the cost of each skill and how frequently it gets used. For those two figures, the `single-agent-loop` skill from Anthropic's single-agent-loop-kit repository relies on an existing command, `/skill-doctor`, which it describes as showing both.